**Q: Someone on our team left their account logged in on several machines. Is there something in the Anthropic Python SDK for logging an organization member out of everything?**

There is. Version 2.6.0 of the Anthropic Python SDK, released on 2026-11-05, added support for signing organization members out everywhere, so 2.6.0 is the version to have installed. That release contained two other additions, both about errors: error codes for External Key validation failures, and an error code for ramp limit errors. If your installed SDK is 2.5.0 or older, it predates the sign-out support and both sets of error codes.